The Kubernetes wizard in the Claude Console creates the Anthropic-side resources for Workload Identity Federation (WIF). Open Workload identity at `platform.claude.com/keys/workload-identity`, click **Connect workload**, and pick the **Kubernetes** tile. The wizard then leads you through three steps: registering the issuer, creating a service account and creating a federation rule. The issuer and rule values you would enter there can be sent to the Admin API instead.